Programmatic Tool Calling (PTC) with the Claude API, in which Claude writes code that calls tools in the code execution environment, may need more API calls than traditional tool calling. The Claude Cookbook tutorial of November 24, 2025 noted this for its expense example on `claude-sonnet-4-6`. Its explanation was that PTC leads to more structured, sequential code that follows best practices, such as keeping the step that fetches expenses apart from the step that checks budgets. The tutorial's comparison table listed 4 API calls for each approach.